Lin builds a desktop assistant that connects to ten vendors' servers. Eight have upgraded, two still remember state per connection, and she is sketching a settings switch so users can mark which is which.

The switch is unnecessary. Under SEP-2567 (created 2026-03-11, Final status), which removes sessions from the Model Context Protocol (MCP), protocol version negotiation already handles mixed-version deployments. A client that supports both versions speaks the old protocol to an unmigrated server and the new protocol to everyone else. Lin's task is to support both versions in her client.

The SEP deliberately avoided shipping one protocol version in which clients support session and sessionless modes simultaneously. That would have cancelled the caching benefit, since a client cannot cache list endpoints such as `tools/list` if any connected server might be session-scoped. The two unmigrated vendors stay on the older version until they adopt explicit state handles.